**Deleting chats on Claude Team and Enterprise plans**

Chat deletion on Claude Team and Enterprise plans removes a chat from the user's visible conversation history, which is the record of prompts and conversations shown in the product. Users can do this themselves. A caveat applies: Anthropic also retains data in its backend systems, so removal from the visible history and backend retention are two separate matters.